**Getting backslashes in a plugin hook's path on Windows**

Some hook scripts in a Claude Code plugin need a Windows path written as `C:\Users\you\...`, yet a hook running through Git Bash gets `${CLAUDE_PLUGIN_ROOT}` with forward slashes. The remedy is to change the hook's form. One option is the exec form, where the process is spawned directly using an `args` array. The other is to add this setting to the hook:

```json
"shell": "powershell"
```

With either choice, the script receives the native path.